Lena maintains a connector for a recipe-planning service, and so far her users have added it to Claude by pasting a URL she emails them. She wants strangers to find it, but worries that going public will alter or trim the tools she built.

Listing it in the Claude Connectors Directory suits her goal. A listing makes the connector discoverable by other people, and it gives the connector a review label. The label is a checkmark if Anthropic has verified the connector, or **Community** if Anthropic has screened it but not reviewed it in depth. Listing doesn't change the tools the connector exposes, so Lena's tool set stays as she defined it. To get listed, she starts with the connector pre-submission checklist and then submits the connector.